At sign-in, at every start, and hourly during an open session, Claude Code in a terminal, IDE, or script fetches the organization's settings. Anthropic logs those fetches under two conditions in a third-party (Desktop 3P) deployment of Claude Desktop: the member is allowed to sign in from Claude Code, and **Report desktop usage to this organization** is switched on. Usage analytics presents the logged events, per member, as Claude Code settings downloads.